A developer who has been writing an agent loop and running tools on the Messages API might decide to stop doing those two jobs by hand. That developer may still be content to operate the process where the Claude agent runs. One Claude build path matches this case: the loop and tool execution come provided, while operating the process remains the developer's task. That path is the Claude Agent SDK.